**`waitForRTMSWebhook()` timeouts: later checks**

`waitForRTMSWebhook()` is the function in the partner-built Zoom plugin's RTMS Bot guide that waits for Zoom's `meeting.rtms_started` webhook. RTMS means Real-Time Media Streams. When it times out, the guide goes beyond the endpoint and subscription checks and advises three more steps. Verify that RTMS was actually started, using the Zoom client or the REST API response. Increase `webhook_wait_timeout_ms` if the meeting starts later than expected. Test webhook delivery with curl:

```bash
curl -X POST YOUR_WEBHOOK_URL
```